**Q: Checking my understanding: the partial JSON parser vendored into the Anthropic SDK for TypeScript won't try to fix JSON that's malformed rather than cut short, like a mismatched bracket?**

Correct. The vendored parser in `src/_vendor/partial-json-parser` of `@anthropic-ai/sdk` does not repair text that is not truncated JSON. Two kinds of input fall into that group. The first is an unknown word or character that appears outside a string, and a backslash outside a string counts as one. The second is a closing bracket that does not match the innermost open bracket, as when `}` arrives while `[` is the most recent bracket still open. This refusal to repair is one of the local changes made to `parser.ts` in the SDK's copy of the npm package `partial-json-parser`.